Lena, who runs a tutoring center, rereads her draft interview questions and notices two problems. One announces the answer she hopes to hear, and another packs two separate topics into a single long sentence. The question writing tips in the job-post-builder skill of Anthropic's small-business plugin cover both. The first tip is to avoid leading questions, and its example of what not to ask is "We value collaboration — how collaborative are you?" The second is to ask one question at a time and not bundle two questions into one. Lena would split her double question into two and ask them separately. She could rewrite the leading one with a behavioral stem from the same skill, such as "Tell me about a time you...", which surfaces real evidence.